**This version of Claude Desktop is too old for the Code tab** is a message from Claude Desktop connected to Claude for Government. It means the app's agent helper, the component containing the Claude Code that runs sessions, is older than Claude for Government accepts in Code. Either the app is out of date, or it hasn't downloaded its new helper. Chat and Cowork aren't affected. To fix it, update the app, allow `downloads.claude.ai`, and then restart the app.